Live-app edits to four fields trigger a restriction in Linked billing, the Claude Platform OAuth beta feature through which customers link their organizations to your app so you can bill requests to them. The fields are the name, logo, homepage, and redirect URIs. After you change one, only people on the app's **Test users** list can make new connections until Anthropic approves. A rejection doesn't lift the restriction. Organizations with invoiced billing, meaning Anthropic invoices them for API usage, are exempt because none of their changes start a review.